Checkmarx, an application security platform sold through the Claude Marketplace, scans trillions of lines of code each year, according to its listing there. The scanning serves the platform's stated purpose, which is to let security and development teams find, prioritize, and fix vulnerabilities before their code ships.